Background jobs in a Ruby wedding-planning app draft seating suggestions with Claude Opus 4.6 on Amazon Bedrock. One job should always call a US region regardless of how the host is configured, and the developer has been overwriting environment variables mid-process to force it.

Anthropic's Ruby SDK offers both behaviors. `Anthropic::BedrockClient.new` without arguments takes its region from `AWS_REGION`, and the `aws_region:` keyword sets it in code. On `bedrock-runtime`, the model prefix then chooses the routing:

```ruby
require "anthropic"

client = Anthropic::BedrockClient.new(aws_region: "us-west-2")

message = client.messages.create(
  model: "us.anthropic.claude-opus-4-6-v1",
  max_tokens: 256,
  messages: [{role: "user", content: "Seat 16 guests at two tables"}]
)
```

`us.` selects the US regional endpoint, which covers `us-west-2`. For global cross-region inference, pass `"global.anthropic.claude-opus-4-6-v1"`. Keep the SDK pinned to a version before API version `2026-10-21`: models numbered 4.6 or lower don't support it on Bedrock and can return a 400 error.